"feat: add shared API contract with Zod schemas" is the commit that ends the first coding stage of the Canopy project management app, made once this check passes:

```bash
cd shared && npx tsc --noEmit
```

By then `shared/src/schemas/` holds seven Zod schema groups: common, project, issue, sprint, board, comment and search. Types derived with `z.infer<>` sit in `shared/src/types.ts`, the route map sits in `shared/src/endpoints.ts`, and `shared/src/index.ts` re-exports them all. This stage, which precedes all other code, is Phase 1 (Shared Contract) of the Canopy build plan in Anthropic's archived re:Invent 2025 demo repository.